Paula Vásquez-Henríquez, who took third place in Anthropic's Built with Opus 4.7 Claude Code hackathon with Maieutic, built her project by the rule it teaches: specify before you build. Maieutic is an IDE that makes students describe their program in plain language before coding, and she gave two full days to the design spec and the technical spec before writing a single line of code. "Maieutic exists because students jump straight to code, and the only way I built it well was by refusing to do exactly that myself," she said in an Anthropic article dated June 15, 2026.